**Retrieve API Key does not return secrets**

The Admin API's Retrieve API Key endpoint (`GET /v1/organizations/api_keys/{api_key_id}`) never returns the secret value of the key it describes, so it offers no way to recover a lost secret. This holds even though the call is made with an Admin API key. In Anthropic's example response, the only trace of the key string is a truncated hint:

```json
"partial_key_hint": "sk-ant-api03-R2D...igAA"
```